**Q: A coworker mentioned SlidesGPT and said it works with Claude. What is it, exactly?**

SlidesGPT is a plugin listed in the Claude marketplace, and its listing page has an "Add to Claude" button for adding it. Its purpose is building presentations with AI. The tagline on the listing reads "Make presentations and slides, export to PowerPoint", which covers both halves of the job: SlidesGPT generates the slides for a presentation, and the finished result can then be exported to PowerPoint. The starting point, as the listing describes it, is a topic that you name for the presentation to be about.